The developer of a language-tutoring chatbot sees that the argument controlling how varied replies are has vanished from the `anthropic` Python SDK 1.x. She wonders whether the service dropped it or only the library did, since she is also planning a later upgrade.

The answer depends on the API version that requests carry. SDK 1.x removed the sampling parameters `temperature`, `top_p` and `top_k` from its method signatures, but it sends API version `2023-06-01`, which still has them. On that version each model decides: Sonnet 4.6 accepts them, for example, while Opus 4.7 returns a 400. Where a model accepts one and the code depends on it, `extra_body={"temperature": 0.2}` delivers it.

API version `2026-10-21`, which SDK 2.x sends, is stricter: it rejects all three parameters on every model. If her chatbot moves to that version, the setting has to be deleted whichever model it uses.